**Q: `tool_use` vs. `tool_result` in the Claude Messages API. Who writes which?**

Claude produces the first, and your application produces the second. Those two block types are the two halves of tool use. A `tool_use` block arrives in Claude's response and holds a call to one of the tools that you declared, so your code reads it. A `tool_result` block holds your answer, so your code formats it and sends it back in a `user` message. The result's `tool_use_id` field ties it to the call, and `content` carries the output.

Async tools, which run slow work in the background on models that support them, use the same pair. For example, a loop ends a call that it stopped with a `tool_result` whose `status` is `failed`.